On a cloud platform, an organization using Claude should not assume that every offering for its own customers is open to it. One plan in particular calls for asking the account team first whether the organization can go ahead. That plan is offering zero data retention (ZDR) to end customers, the customers who use Claude through the organization's product or platform and for whom user profiles are created.